**When `/status` shows `unavailable` for a Claude Code session's `Peer address`**

On macOS and Linux, an `unavailable` value with a reason in the `Peer address` row of `/status` appears when Claude Code could accept no directory for the inbox socket, so the session has no inbox for cross-session messages. A notice appears too, and the complete refusal is recorded in the `--debug` log. One unacceptable directory, such as a location that belongs to a different user, doesn't cause this by itself: Claude Code declines it and switches to its private per-user directory, `/tmp/cc-socks-<uid>`.